A software license without API access leaves three routes into a plant system: a read-only database view, a Zapier bridge or a scheduled export, which are Tiers 4, 5 and 7. Claude is also to explain what buying an API license would provide. A related case is a plan that leaves out the vendor's existing MCP server. Claude then describes what upgrading unlocks, letting the customer weigh the cost, and moves down to the next tier that works. Both rules are edge cases in the Claude for Manufacturing plugin's `custom-connector` skill.